**Q: What was ABC Legal building next with its agents?**

As of Anthropic's August 17, 2026 customer story, ABC Legal's Claude Managed Agents fleet was continuing to grow. In-flight projects included a service photo reviewer, a PagerDuty triage agent, a daily KPI digest and expanded Tuner loops on existing agents. A Tuner is an agent that drafts prompt or config changes as pull requests for human review. The team was also identifying more "X-as-code" candidates, namely notification templates, event routing rules and dispatch logic. These could be moved into repositories where agents can read them, reason about them and propose improvements.